A commercial lawyer worries that an automated reviewer will judge a supplier's contract by the liability cap her company offers its own customers, which would get the analysis backwards.

The cold-start-interview skill of Anthropic's Commercial Counsel plugin (`commercial-legal`, in anthropics/claude-for-legal) addresses this by asking which side to calibrate the playbook, the team's contract positions, for:

- **Sales-side:** the company is the vendor, usually on its own paper.
- **Purchasing-side:** the company is the customer, usually on the vendor's paper.
- **Both.**

The choice changes risk appetite, standard and fallback terms, approval thresholds, liability caps and indemnity direction. According to the skill, the review skills check a contract against the matching side's playbook only, and never apply a sales-side position to a purchasing-side contract or the reverse. Her supplier agreement would be checked against purchasing-side positions.